Audio and video begin only after the join has completed in the Windows Video SDK example of the partner-built Zoom plugin. The join request itself uses `context.audioOption.connect = false`, `context.audioOption.mute = true` and `context.videoOption.localVideoOn = false`. After the session is joined, this code runs, with `g_sdk` as the SDK pointer:

```cpp
IZoomVideoSDKAudioHelper* audioHelper = g_sdk->getAudioHelper();
if (audioHelper) {
    audioHelper->startAudio();
}
IZoomVideoSDKVideoHelper* videoHelper = g_sdk->getVideoHelper();
if (videoHelper) {
    videoHelper->startVideo();
}
```

The delegate callback containing it is `onSessionJoin()`.